spArxx.io, a blockchain timestamping connector in the Claude marketplace, says its process is "zero-knowledge by design." By its account, a user's file is never uploaded, watermarked or altered. The only thing that reaches spArxx.io is the file's cryptographic fingerprint, and the contents of the file remain private to the user who owns it.